If the commands you type with the `!` prefix in Claude Code still run in Bash after you selected PowerShell, the PowerShell tool may be off, since Claude Code uses Bash in that case. Setting `CLAUDE_CODE_USE_POWERSHELL_TOOL=1` turns the tool on, which is the condition for the `"powershell"` value of `defaultShell` to work. The fallback also runs the other way: with `defaultShell` set to `"bash"` on a machine where Bash isn't installed, PowerShell runs the commands.